**Q: Westlaw research inside Claude for Legal: possible? What do I need?**

Yes, through `cocounsel-legal`, a partner-built plugin from Thomson Reuters in Anthropic's Claude for Legal marketplace. It adds Westlaw Deep Research, which produces fully cited reports covering caselaw, statutes, regulations, Practical Law and secondary sources. A single run can span up to three U.S. jurisdictions. To use it, you need a CoCounsel Legal subscription with the MCP connector enabled; an MCP connector is the server that links Claude to an outside system. The CoCounsel Legal connector uses OAuth. Because the plugin is partner-built, Thomson Reuters owns its code, connector and support channel.